Daniel is a product manager at a bicycle rental company, drafting a plan for in-app customer support on iPhone. Before he promises features to his operations team, he wants to know which kinds of contact the developers have building blocks for.

The Zoom plugin for Claude, a partner-built plugin in Anthropic's `anthropics/knowledge-work-plugins` repository, has a `contact-center/ios` skill that lists four services in the Zoom Contact Center SDK for iOS:

- `chatService`
- `zvaService`
- `videoService`
- `scheduledCallbackService`

These line up with the four integration types that the skill says it is meant for: chat, ZVA, video and scheduled callback. Daniel can give each service its own row in the plan and ask the developers which of the four the first release will use.